`skills/build-zoom-meeting-app/SKILL.md` and `skills/build-zoom-bot/SKILL.md` are the two build skills among the primary entry skills of the Zoom Plugin, found in the anthropics/knowledge-work-plugins repository. With `build-zoom-meeting-app`, the plugin implements a meeting app that is either embedded or managed. With `build-zoom-bot`, it implements a meeting bot or a recorder.